Priya maintains a Model Context Protocol (MCP) client for a video-editing studio, where render jobs take many minutes. Reading the design history of call-now, fetch-later requests, she looks for a startup handshake that tells her which servers offer them, and she finds none.

The omission was deliberate. SEP-1686 (Tasks), an MCP proposal created 2025-10-20, designed tasks to work without capability negotiation, unlike tools, resources and prompts. A task is a primitive with an ID that a client uses to query a request's state and results. The proposal's two aims were graceful degradation and per-request flexibility, so a client learns about support by using tasks.

SEP-1686 is Final and records the experimental tasks feature of the `2025-11-25` specification as accepted. Later protocol changes are not reflected in it, so Priya should take authoritative requirements from the current specification and its changelog.